**Pinning a hosted plugin manifest in Claude Desktop**

Claude Desktop refuses a hosted `marketplace.json` when its SHA-256 digest differs from the one recorded in managed configuration, which ties a `url` marketplace (a manifest fetched over HTTPS) to one exact file. Recording the digest is mandatory for two values of `installationPreference`: `required` and `auto_install`. Release v1.32352.0 (2026-08-17) introduced the string subfield for the digest, in beta at the time, under the name `allowedPluginMarketplaces[].manifestSha256`.